**Skill sharing on Claude Team and Enterprise plans**

Skill sharing lets you pass a skill, a process written down for Claude, to colleagues. It is available on Team and Enterprise plans, unless it is off for your organization. There are two routes: share the skill with specific people, or publish it to the organization if your admin allows that. Each person you share it with turns the skill on before using it for the first time.